**How to name a tool when pinning an MCP tool list**

Leave the server name out when identifying a tool in a pinned list, the fixed copy of a server's tools for the Claude API's Model Context Protocol (MCP) connector. A tool that the server `example-mcp` lists as `echo` is entered simply as `echo` in `name`. Beside it go the tool's `description` and its `input_schema`. Under beta header `mcp-client-2026-11-21` or `mcp-client-2026-09-15`, these three-field objects make up the `tools` array of an `mcp_toolset`.